A specific task that used to take a long time and now takes a fraction of it can be more convincing than other measures of an agentic coding rollout. Anthropic makes this claim, qualified with "sometimes," in its guide to scaling agentic coding across an engineering organization, after listing indicators such as sprint throughput and migration velocity. The guide describes concrete examples as the simplest measure and at times the most persuasive.